The head of developer experience at a logistics company rolled out Claude Code three months ago. Nobody disputes that developers need productivity tools, but he is unsure what he should be measuring now.

Kashyap Coimbatore Murali's guide "A quickstart to measuring the return on your Claude Code investment" assumes a team in roughly this position. It says the team probably already understands the need for such tools, and that what it needs next is telemetry, the usage data that Claude Code can export. In the author's view, telemetry should answer three questions:

1. Are developers actually using it?
2. Which teams are getting the most value?
3. What is the real cost per feature or bug fix?

These cover adoption, value by team and unit cost. To collect the data, the guide sets up OpenTelemetry metrics from Claude Code, sent to Prometheus.